The `Allow direct messages` toggle and the `Who can tag Claude` setting, both on the Claude Tag page, govern group direct messages (DMs) in Slack exactly as they govern one-to-one DMs. Claude Tag is Claude working in a team's Slack on a Team or Enterprise plan. Group DMs with it also stop in any workspace where Claude Tag is switched off. There is no setting that covers group DMs alone.